**Q: Which strict tool calls survive when Claude's response fails schema enforcement, and does streaming change that?**

Position decides it. Strict tools are those marked `strict: true`. In a response that ends with `schema_enforcement_failed` (models later than Claude 5.5), the call that doesn't match its schema is left out, and so is every call after it. Calls that came earlier can stay. Streaming adds two wrinkles. The mismatched call's block can stay open on the stream. In the Python and TypeScript SDKs, a stream helper's final message can also end with a `tool_use` block whose `input` is incomplete. Whatever survives, don't execute it: discard the response, and run tools only when the stop reason is `tool_use`.